An administrator at a university computing center, Mei, pushed two shared servers to all Claude Code users, but only one turned up. The missing one had an address starting with `http://`.

Her tool is the managed setting `managedMcpServers` (Claude Code v2.1.259 or later), and its entries have a fixed form. The value is an object keyed by server name. Each entry uses the shape that `.mcp.json`, the project MCP server file, uses for an `http` or `sse` server. An `https://` `url` is required, while `headers`, `oauth` and the other HTTP and SSE options are optional. Claude Code drops any entry that fails validation.

A valid entry looks like this:

```json
{
  "managedMcpServers": {
    "search": { "type": "http", "url": "https://search.example.com/mcp" }
  }
}
```

When the key is left unset, which is the default, managed settings provide no servers.